User growth of 2x within two months is one of the results in Anthropic's case study of ChatPlace, an AI platform for content creators. Part of the increase came from former users returning after friction in content creation had caused them to leave. The two-month period is counted from the launch of ChatPlace's AI content agent, a product named Virale.